A hotel group's booking assistant already reaches internal MCP servers through a running MCP tunnel stack in Claude Enterprise. The network team is moving everything behind an HTTP forward proxy, and its ticket proposes blocking direct internet access on the same evening that the new configuration ships.

The developer should ask to split that ticket in two. For a stack that is already running, the direct route to Anthropic stays open until the tunnel client, the component that holds the connection to Anthropic, is shown to use the forward proxy. Its `doctor` command provides that check by showing how the client connects. A client that lacks the forward proxy's address still depends on the direct route and loses its connection when the route closes. The order is to apply the change, run `doctor`, fix anything that fails, and close the route after the check passes.